**Live plugin updates from a folder**

A developer drops a plugin into a folder while an interactive Claude Code session is open. One of two things follows. Either the plugin takes effect at once, or Claude Code keeps the change pending and displays a notice to run `/reload-plugins`. The second outcome occurs when the change would make the next request re-read the entire conversation without the prompt cache. Taking a plugin out of the folder works the same way. This applies to a folder of plugins passed with `--plugin-dir` and requires Claude Code v2.1.265 or later.